Midway through a long translation job, Yuki's agent refuses its next turn, and starting a fresh run from the same agent fails as well. Nothing in her code changed, but an administrator had just shortened the workspace's list of permitted regions. This is how the `inference_geo` pin in Claude Managed Agents is designed to behave. The pin, which fixes the geography that serves an agent's model requests, is validated at three points: when the agent is saved, when a session is created, and on every turn.

Yuki's agent was pinned to `"global"`, and `allowed_inference_geos` was narrowed to exclude that value. New sessions from a now-disallowed agent are blocked, and a running session isn't grandfathered: its next turn is refused. That strictness is what makes the pin usable as a residency control. The other accepted value is `"us"`, subject to the same allowlist.